**Which environment variable sets the allowed path for the Filesystem MCP server?**

*I configured the Memory server for Claude with an `env` block, so I expected Filesystem to work the same way.*

The Filesystem entry doesn't need an `env` block for this. The path of the allowed files is passed in `args`, as the argument after the pinned package name. Filesystem is the Model Context Protocol (MCP) reference server for secure file operations with configurable access controls, and its entry goes under `mcpServers` in your configuration for Claude:

```json
{
  "mcpServers": {
    "filesystem": {
      "command": "npx",
      "args": [
        "-y",
        "@modelcontextprotocol/server-filesystem@2.4.1",
        "/path/to/allowed/files"
      ]
    }
  }
}
```

Swap `/path/to/allowed/files` for your own path. Keep the version exact, and update the pin when a security fix is released.